**HTTP 403 when retrieving a Claude Tag Bundle's repositories**

HTTP status 403 is shared by all four endpoint-specific errors that a request to `GET /v1/organizations/claude_tag/bundles/{bundle_id}/repositories` can produce, so the status alone does not tell them apart. The value of `error.details.error_code` does. The four values are `organization_level_scoped_api_key_required`, `compliance_configuration_restricted`, `claude_tag_writes_not_enabled` and `api_key_scope_missing`. They belong to Get Bundle Repositories, a beta endpoint of the Claude API for Claude Tag Bundles, which can also return the API's general HTTP errors.